An IT manager at an architecture firm has been asked two questions by the partners: can staff let Claude Cowork proceed without signing off by hand, and should that be how new work begins? He looks for the answer on the Cowork page of the organization settings and doesn't find it.

The mode in question is "Automatically approve," also called auto mode. On Team and Enterprise plans, it is governed by two organization settings, and both sit in **Organization settings > Capabilities**. The first, **Allow "Automatically approve" mode**, decides whether members can use the mode at all. The second, **Start new tasks in "Automatically approve" mode**, decides whether new chats and tasks can begin in it. Each of the partners' questions therefore maps to one setting, and he can review both on the Capabilities page.